An IT administrator, Ngozi, restricts which MCP servers her developers may use in Claude Code by listing the approved ones in `allowedMcpServers`. She never listed an Artifacts server, yet after an update developers can use it, and she wonders whether the allow list has broken.

The behavior is intended. On December 4, 2026, Claude Code 2.1.337 changed `allowedMcpServers` so that it no longer blocks Claude Code's own Artifacts server. Leaving that server off the allow list therefore does not shut it out.

Two controls still block it. One is `deniedMcpServers`, the list of MCP servers that are refused. The other is the organization's Artifacts setting. If Ngozi wants the Artifacts server unavailable, she uses either of those instead of relying on its absence from `allowedMcpServers`.